Teams messages, meeting transcripts, calendar events, and SharePoint pages and lists reach Claude without any Microsoft Purview label check. The same holds for text quoted in replies, content Claude itself creates, the files within a folder Claude copies, moves or deletes, and image or text attachments on an unblocked email. Among file types, only Office, PDF and MP4 are examined, so text files, images and archives pass through. These are the exceptions to sensitivity label blocking, the Enterprise-plan control in Claude's Microsoft 365 connector.